**Late result after a response with tool calls (async tools, Claude Messages API)**

A late result, the delayed `tool_result` for a call first answered with `status: "running"`, shares a message with other answers when Claude's last response contained tool calls. It goes in the `user` message that answers those calls. All `tool_result` blocks in that message come before any text, as in every `user` message, and they can be in any order among themselves. Below, `toolu_05` is a new call and `toolu_01` is the earlier async call:

```json
[
  { "type": "tool_result", "tool_use_id": "toolu_01", "content": "Job 12 finished: all tests passed." },
  { "type": "tool_result", "tool_use_id": "toolu_05", "content": "File saved." }
]
```